Lena administers Okta for a media company. A colleague setting up central sign-in for Claude Code sends her the login address he plans to use, `https://example.okta.com/oauth2/default`, and asks whether anything must change on her side so that users' email addresses come through.

Something does. That address is an Okta custom authorization server, and the service her colleague is deploying, Claude apps gateway, needs the identity provider to supply `email` and, optionally, `groups`. Lena configures the custom authorization server to return `email` in the id_token, the token that describes the signed-in user. If the company wants group information at the gateway, she has it return `groups` in the id_token too.

The advice differs when `oidc.issuer` is the Okta org authorization server, such as `https://example.okta.com`. There the id_token can omit both claims, so the gateway needs `oidc.userinfo_fallback: true`.